**Q: I assumed the Early Reachability Audit in the Claude Security plugin only looks at code my default config can reach. Is that right?**

No, that describes stage 1. The attack-surface-analysis skill in the Claude Security plugin for Claude Code runs as a pipeline of stages, and the Early Reachability Audit is stage 2. It is configuration-independent identification: every configuration-gated branch is treated as takeable, and the options a path needs are recorded rather than used to prune it. Stage 1 covers what the default configuration reaches and gates what default functionality does not use. Stage 3 covers how non-default configuration combinations interact, either by silently disabling enforcement or by leaving state that is accepted but inconsistent.